Videos, quizzes, quick checks, and members-only lessons do not stay in the interactive card that displays an item from Anthropic's learning site; they open outside it. Exercises are different, since most of them run in the card, provided the learner has a recent version of the Claude desktop app or of Chrome on a computer. These conditions apply to the Claude Academy connector.